The SDK tool runner, a beta feature of Anthropic's Claude SDKs, performs four jobs automatically. First, it executes a tool whenever Claude calls that tool. Second, it drives the request/response cycle. Third, it keeps track of conversation state as the exchange continues. Fourth, it supplies type safety and validation. Together these replace the manual handling of tool calls, tool results, and conversation management.